User profile deletion on Claude Platform fits two situations: an end customer closes their account, or they ask you to erase their data. A user profile is the per-customer record whose `uprof_` ID travels on that customer's inference requests. For a customer who is leaving, the order is fixed. First take the ID off their requests, and only afterward call `DELETE /v1/user_profiles/{id}`. The delete is permanent.